**Claude Desktop may delete synced plugins when they are turned off**

Claude Desktop saves synced plugins and skills on members' computers. When a Claude Team or Enterprise organization turns plugins and skills off under Policy in Organization settings, the app may remove those saved items together with any changes members made to them. Removal can include plugins the organization installs by default or requires, as well as plugins members installed or uploaded to their own accounts. After plugins and skills are turned back on, the items download again, but the members' changes don't come back.